Mei, a front-end developer at a bike-share company, is packaging a station map to appear inside a chat. Her project has one HTML file, a stylesheet and her own script, plus a mapping library served from another domain. She isn't sure where these files should live or who delivers them to the user.

In MCP Apps, the interactive interfaces of the Model Context Protocol (MCP), the host application fetches the UI resource from the MCP server. That resource contains an HTML page, and for simplicity it is often bundled with its JavaScript and CSS, so Mei can fold her stylesheet and script into the page. Bundling isn't the only route. An MCP App can also load external scripts and resources from origins specified in `_meta.ui.csp`, so she lists the mapping library's origin there.